Hana builds a desktop app for a sales team whose hosts want the meeting assistant's question feature switched on without hunting through menus. Which calls do that, and when should her code make them?

The partner-built Zoom plugin's AI Companion example for the Zoom Meeting SDK for Windows takes two steps for AI Query, the feature that answers questions about meeting content. It enables the feature with `EnableQuery()` on the `IMeetingEnableQueryHandler`, and it starts the feature with `StartMeetingQuery()` on the `IMeetingStartQueryHandler`. Each call happens only when the handler is non-null and `IsForRequest()` returns false.

```cpp
void onQueryStateSupportedButDisabled(
    IMeetingEnableQueryHandler* pHandler) override
{
    if (pHandler && !pHandler->IsForRequest()) {
        pHandler->EnableQuery();
    }
}

void onQueryStateEnabledButNotStarted(
    IMeetingStartQueryHandler* pHandler) override
{
    if (pHandler && !pHandler->IsForRequest()) {
        pHandler->StartMeetingQuery();
    }
}
```

Starting AI Companion features requires host privileges and a meeting in progress.